Nothing can be mounted underneath a regular file, so a write deny on `f/x` has no place for a mount point when `f` is a file rather than a directory. The fallback is to bind `f` read-only, and that binding holds the file in place. This is how Anthropic Sandbox Runtime (srt) on Linux, which enforces denies through bubblewrap mounts, treats a setting like `denyWrite: ["f/x"]`.